A marketer has a free half hour between meetings and wants to know whether that is enough time to get an automation built by chat. Anthropic's case study on CodeWords, the conversational workflow automation platform from Agemo, gives build times for two kinds of job. With Claude, simple automations that had taken 11 minutes completed in 115 seconds. Complex automations fell from 25 minutes to 6 minutes. The case study explained the drop for complex automations largely by the fact that fewer iterations were needed to fix issues. Going by those reported figures, either kind of build would fit within the marketer's half hour.